**Reviewing a pull request that validates Claude's token**

Omar is reviewing a teammate's code for the gateway that will admit Claude's calls from Slack into their university's scheduling system. The code confirms the signature and nothing else, and he wants a complete list to hold it against.

Any system accepting an identity token from Claude Tag's Federated agent access checks five things:

1. **Signature**, against the public keys Anthropic publishes.
2. **Issuer**. Together with the signature, this proves Anthropic issued the token.
3. **Audience**, which proves the token was issued for the destination it's presented to: your gateway, authorization server, Google Cloud provider, or AWS.
4. **Expiry**, which proves the token is fresh.
5. **Subject**, which names your organization.

Omar should send the code back until all five are in place. The first four can pass for another organization's token, so the subject can't be skipped.